A supervising attorney in a criminal defense clinic reviews intake write-ups from several students. She wants each one to finish by laying out what could happen next, and she wants that choice left to a lawyer.

The client-intake skill in Anthropic's legal-clinic plugin, found in the claude-for-legal repository and run as `/legal-clinic:client-intake`, is written that way. It tells Claude to end its output with a next-steps decision tree, a set of branching options for what to do after the intake. The tree is defined in the `## Outputs` section of the plugin's CLAUDE.md file, so that is where she can look up its definition.

The division of labor is put in one sentence: "The tree is the output; the lawyer picks." Claude is told to supply the options at the close of the intake, and selecting among them is the lawyer's job.